Aisha is debugging a travel-booking agent that has a dozen calendar-related tools among several hundred. She expected a request about scheduling to bring in all twelve, but only a handful became available.

That is normal for tool search in the Claude Agent SDK, the feature that discovers and loads tool definitions on demand. By default, one search returns no more than five tools, the most relevant ones. Those stay in context for later turns until the SDK compacts the messages where the agent discovered them, after which the agent searches again when it needs them. Each search costs one extra round-trip. To help the right calendar tool rank among the five, Aisha gives each one a descriptive name and a keyword-rich description, since searches are matched against those two fields.